Jonas, a support lead, is in the public #support channel and asks Claude to post a ticket summary in #product. He expects it to pick up the analytics tool connected for #product, and it doesn't. Later he tries again from his private leads channel, and nothing is posted.

Both results follow Claude Tag's rules for posting across Slack channels. When someone asks Claude in one channel to post into another, Claude works with the access and instructions of the channel where it was asked, not the target channel's. From a private channel, Claude doesn't post anywhere else. In the other direction, nothing asked elsewhere makes Claude post into a private channel.

To have Claude work with the access and instructions of #product, Jonas makes the request in #product itself.